A legal-research startup compares its contract-review assistant on `claude-opus-5-6` against its usual model. The assistant has an effort level configured, and the developer assumes the trial run keeps it after swapping only the model name.

It doesn't. In Claude Managed Agents, `agent_with_overrides` changes an agent's configuration for one session, and a `model` override replaces the agent's whole `model` object. The agent's `effort` isn't carried over, so an override without `effort` runs at the overriding model's default effort level.

To choose a level, set `effort` inside the override's `model` object. In Python, with `effort_level` holding the wanted level:

```python
session = client.beta.sessions.create(
    agent={
        "type": "agent_with_overrides",
        "id": agent.id,
        "model": {"id": "claude-opus-5-6", "effort": effort_level},
    },
    environment_id=environment_id,
)
```

A level that the model doesn't support returns a 400 error.